**`APIError` and `APIStatusError` in the Claude API Python and TypeScript SDKs**

`APIError` is a base exception class that exists in both the Python SDK and the TypeScript SDK for the Claude API. `APIStatusError` is a second base class, and of these two SDKs only Python has it. Python handlers use `anthropic.APIStatusError` to catch non-2xx HTTP responses that no more specific clause handled. TypeScript has no class of that name, so its handlers end with `Anthropic.APIError`.